**One result format for live requests, another for batches**

A team wants every tool result to state its outcome explicitly. In ordinary requests to the Claude Messages API this works for each tool that the application runs: the first result can say that the call ended well or ended in error, and such a call needs no wait tool declared. The same blocks can't be used in batch processing, which permits no such field on a `tool_result`. The field is `status`, the two ending values are `completed` and `failed`, and a batch excludes `running` as well.